**Can a retry carry both `fallbacks` and a fallback credit token?**

*Seems like they'd go together.*

They can't share a request. When a Claude API retry sets `fallbacks` and also includes the fallback credit token from a refusal, it's rejected with a 400 `invalid_request_error`:

```text
fallback_credit_token: cannot be combined with `fallbacks`
```

Take `fallbacks` out of the retry and send it again. If a shared request builder adds `fallbacks` to every call, have it skip that field on retries that redeem a token. Fallback credit is a beta feature, and its header is `fallback-credit-2026-07-01`.